**SEP-2243 on observability, rate limiting and WAFs**

SEP-2243, a Model Context Protocol (MCP) proposal created on 2026-02-04, lists monitoring and policy enforcement among its motivations. When MCP fields exist only in the JSON-RPC payload and not in HTTP headers, observability tools get limited visibility into MCP traffic patterns. Rate limiters and web application firewalls (WAFs) are also unable to apply policies based on MCP-specific fields. The proposal addresses both gaps by exposing key fields as headers on the Streamable HTTP transport.